**Q: Am I right that Granted can be used to look into the foundations themselves, including their finances and who runs them, and not just their grants?**

Yes. The Claude marketplace listing for the Granted plugin says that users can research 133,000 US foundations. It names two kinds of information for that research: IRS 990 financials and key officers. Someone sizing up a private foundation could therefore use Granted, as the listing describes it, to look at both the foundation's financials and its officers. The figure of 133,000 is the listing's own count and refers to foundations in the United States. Foundation research appears in the listing alongside the plugin's natural-language search of federal, state and private foundation grant opportunities.